On claude.ai, the plugin catalog Dmitri uses is titled "Organization library." He is a support engineer who has just added it to Claude Code, and he isn't sure what to type after the `@` in an install command, given the space and the capital letter.

Claude Code gives every marketplace added from claude.ai a local name. That name begins with `claudeai-` and is derived from the name claude.ai lists the marketplace under, so "Organization library" is registered as `claudeai-organization-library`. Plugins from it install by that local name:

```bash
claude plugin install <plugin>@claudeai-organization-library
```

Dmitri replaces `<plugin>` with the plugin's name. Adding a claude.ai marketplace requires Claude Code v2.1.273 or later and applies to terminal sessions where plugins sync from the claude.ai account.